Server-side buffering of a tool call's input adds waiting time for an application that streams Claude Messages API responses and wants that input early. Claude Platform has a tool use feature that skips the buffering and streams the tool input JSON directly, for lower latency. Its name is fine-grained tool streaming, and it is the feature to look at when the delay before tool input arrives matters.